**Q: Claude's reply has a sentence of chatter, then my JSON object. Quickest way to strip the chatter in Python?**

Slice from the first `{` to the last `}` and parse what lies between. The Claude Cookbook "JSON mode" recipe (March 3, 2024) does it with this helper:

```python
import json

def extract_json(response):
    json_start = response.index("{")
    json_end = response.rfind("}")
    return json.loads(response[json_start : json_end + 1])
```

`index("{")` locates the opening brace, `rfind("}")` locates the final closing brace, and the `+ 1` keeps that brace in the slice. This approach suits a response holding a single JSON object. When a long, complicated prompt yields several JSON outputs, a brace search doesn't do the job, so have Claude wrap each item in specified tags and extract those instead.